**We just hired two people and I want them in our Claude Team organization. What's the way to invite them from the redesigned settings screen?**

Select the plus button at the top of the page. In the new Organization settings layout, which covers Team and Enterprise plans, that button is for inviting members, and using it doesn't involve the menu's sections. It shares the top of the page with Search, which finds a setting by name. To confirm you are on this layout, check that the search box is at the top of the page and not in the menu. The redesign didn't alter permissions, so those remain what they were.